The `ncr-writeup` skill in Claude for Manufacturing has a fallback for runs where the `Artifact` or `ArtifactData` tools are unavailable. The nonconformance report (NCR) itself is unaffected. The Quality page is offered in the conversation, showing this NCR only, together with the line "The Quality Register was not updated." The Quality Register is the page that lists NCRs run through the plugin. A request to close an NCR is not recorded in this situation, and the reply says so.